**Which Cargo flag prepares a Rust service for Claude spans?**

A Rust developer wants each request to Claude recorded as an OpenTelemetry span and viewed in an observability platform. In Rust, the install command for the Anthropic SDK carries an extra flag for this purpose, selecting a feature while the dependency is added:

```bash
cargo add anthropic --features opentelemetry-0_33
```

The value after `--features` is the part to remember: the Anthropic Rust SDK's Cargo feature for OpenTelemetry tracing is `opentelemetry-0_33`.